New deal valuation is a sample use case for Claude's Databricks connectors, which link Claude to an organization's Unity Catalog functions, AI Search indexes and Genie natural language queries. At an illustrative private equity firm, the example prompt reads: "We're evaluating TechCorp acquisition (SaaS, $45M revenue, $12M EBITDA). What's a fair valuation and how much debt can we support? Include previous due diligence records in your analysis." The request describes the target, asks two questions, and tells Claude to draw on the firm's earlier due diligence documents.